While testing her recipe-planning chatbot, freelance developer Lucía pasted her Anthropic credential straight into `index.ts`. Now she is about to push the project to a shared Git repository and realizes the secret would travel with the code.

The TypeScript version of the Model Context Protocol (MCP) "Build an MCP client" tutorial handles this with a `.env` file, a local file of environment variables. The client needs an Anthropic API key, which comes from the Claude Console. Lucía removes it from her code and stores it under the name `ANTHROPIC_API_KEY`:

```bash
echo "ANTHROPIC_API_KEY=your-api-key-goes-here" > .env
```

She replaces the placeholder with her real key, then tells Git to ignore the file:

```bash
echo ".env" >> .gitignore
```

The tutorial warns explicitly that `ANTHROPIC_API_KEY` must be kept secure, so Lucía adds the `.gitignore` entry before her next commit.